`anthropic_workspace_service_account` adds a service account to a workspace in Anthropic's Terraform provider, which is in beta. It matters when one configuration creates a workspace and a second manages Managed Agents resources in it. If the second configuration's credential comes from a federation rule that the first one creates for the workspace, the first must also use this resource to add the rule's service account. The alternative to a rule is a login:

```bash
ant auth login --profile <new name> --workspace-id <id>
```